**What's actually sensitive in an MCP tunnel deployment on Kubernetes? I've been treating the federation rule ID like a password.**

The rule ID isn't one. In Anthropic's Helm chart for MCP tunnels on Claude Platform (research preview), the `api.wif.*` values, such as `federationRuleId` and `organizationId`, are identifiers rather than secrets. Helm recording them in its release-history Secrets is not a risk.

Your attention belongs on the `mcp-tunnel` Secret, which the setup component creates on a programmatic-access install. It contains the tunnel token and the TLS private keys, making it the sensitive data at rest. Protect the namespace that holds it with whatever standard practices your organization applies to Kubernetes Secrets.